Always-on adaptive thinking and unsupported forced tool use are the two Messages API rules on Claude Fable 5.2. Their effect on existing code varies with the model being left behind:

| Starting model | Breaking rules |
| --- | --- |
| Claude Opus 5 or an earlier Claude Opus model | Both |
| Claude Fable 5, Claude Mythos 5 | Forced tool use only |
| Claude Fable 5.1, Claude Mythos 5.1, Claude Opus 5.6, Claude Opus 5.5 | Neither |

Forced tool use refers to `tool_choice` set to `{"type": "any"}` or `{"type": "tool", "name": "..."}`.